**How to run a multi-turn tool loop with thinking (Claude API, Python SDK, Claude Sonnet 5.5)**

A response whose `stop_reason` is `"tool_use"` contains one or more `tool_use` blocks, each a request from Claude to run a tool. The application runs them, reports the results, and repeats until Claude stops asking.

1. Start a history list containing the original user message.
2. Loop with `while response.stop_reason == "tool_use":`.
3. Append the entire assistant turn, `response.content`. Its thinking, text and `tool_use` blocks stay in order and go back exactly as received, because thinking blocks are signed and bound to the conversation so far.
4. Collect every `tool_use` block. Claude Sonnet 5.5 may call several tools in parallel in one turn, so handling only the first leaves calls unanswered.
5. Answer each call with a `tool_result` block whose `tool_use_id` is the `id` of the call it answers, with the result serialized by `json.dumps`.
6. Send the results in a single user turn and make the follow-up request with the same thinking configuration.

In this code, `client` is `anthropic.Anthropic()`, `tools` is the list of tool definitions, `user_message` is the first message, `response` is the reply to it, and `run_tool` is your own function that executes a tool by name:

```python
import json

full_conversation = [user_message]

while response.stop_reason == "tool_use":
    full_conversation.append({"role": "assistant", "content": response.content})

    tool_use_blocks = [block for block in response.content if block.type == "tool_use"]
    tool_results = []
    for tool_use_block in tool_use_blocks:
        tool_result = run_tool(tool_use_block.name, tool_use_block.input)
        tool_results.append(
            {
                "type": "tool_result",
                "tool_use_id": tool_use_block.id,
                "content": json.dumps(tool_result),
            }
        )

    full_conversation.append({"role": "user", "content": tool_results})
    response = client.messages.create(
        model="claude-sonnet-5-5",
        max_tokens=16000,
        thinking={"type": "adaptive", "display": "summarized"},
        output_config={"effort": "xhigh"},
        tools=tools,
        messages=full_conversation,
    )
```

After the loop exits, `response` holds the turn in which Claude requested no further tools.